One folder is the whole handoff when a high school teacher wants Claude to make sense of his class and help plan for its different groups. Inside are his scores, attendance and notes on how students are grouped. Claude forms a picture of the classroom from those files and draws on it for differentiated lesson planning. In Claude for Teachers, this example workflow carries the title "Understand My Classroom, Build Tomorrow".